The `bump-plugin-shas` action in anthropics/claude-plugins-community, which refreshes pinned plugin SHAs and opens a pull request, asks little of the workflow that calls it. Two permissions are enough:

```yaml
permissions:
  contents: write
  pull-requests: write
```

No app has to be installed, and no secrets are needed beyond the default token. The action's `github-token` input defaults to `${{ github.token }}`.